**`web_fetch` (Claude Managed Agents): the URL must appear first**

`web_fetch`, the page-retrieval tool of a Claude Managed Agents agent, was narrowed on October 7, 2026. From that date it fetched a URL only if the URL had already turned up in the session. Examples of places that qualify are the text of a user message, a result from the `web_search` tool, and a page that an earlier `web_fetch` call returned. The restriction lowers the risk of data exfiltration. When an application needs the agent to open one particular address, it writes that address into the text of a `user.message` event.